An engineer at a video-hosting startup has Claude launch transcoding jobs from the shell. One job ran past the 30-second limit that her service enforces. She knows Claude should hear about it, but she is unsure which role the message takes and what shape it has.

With the Claude API's bash tool (`bash_20250124`), the application runs each command Claude requests and reports back. An error report travels the same way as a normal result: in a message with the role `user`, holding a `tool_result` block. The block's `tool_use_id` repeats the ID of the `tool_use` block in which Claude asked for the command, `content` carries the explanation, and `is_error` marks the call as failed:

```json
{
  "role": "user",
  "content": [
    {
      "type": "tool_result",
      "tool_use_id": "toolu_01A09q90qw90lq917835lq9",
      "content": "Error: command did not finish within 30 seconds",
      "is_error": true
    }
  ]
}
```

She appends this message to the same conversation and sends the next request.